`image`, `svg`, `json` and `text` are attachment kinds that the full `/claude-api hillclimb` eval viewer renders directly when showing a Claude app's transcripts. The first two, `image` and `svg`, are drawn inline. The other two, `json` and `text`, are placed in a `<pre>` element. All four have a Hide/Show toggle. This rendering belongs to the full viewer only, since the lite report shows no artifacts.